If you change a Claude plugin that your Team or Enterprise organization has already approved for its library, colleagues keep running the approved version while your update waits. They move to the new one only once it clears the same review that the original went through. The way to start that process is to open the plugin in Customize > Plugins and publish it again.